The customer typed a plain sentence with no structured fields: "Please cancel order O1 for me." In the sample output of the Claude Cookbook recipe "Creating a customer service agent with client-side tools" (April 3, 2024), whose Python code calls `claude-opus-5-5` through the `anthropic` SDK, Claude extracted "O1" from that sentence and placed it in the required `order_id` parameter:

```json
{
  "order_id": "O1"
}
```

Three tools were available, covering customer lookup, order details and cancellation. The one that Claude chose for this message was `cancel_order`.